**Specification: the outcomes that a fallback credit retry helper reports**

A helper that retries refused Claude API requests shouldn't return a plain success flag. With fallback credit (beta, header `fallback-credit-2026-07-01`), the retry to a fallback model carries a token from the refusal, and the request can succeed while the credit fails. This Python function labels a successful retry from its parsed JSON body:

```python
def credit_outcome(body: dict) -> str:
    status = body["usage"]["fallback_credit"]["status"]
    if status == "redeemed":
        return "credited"
    if status == "not_applied":
        return "answered_without_credit"
    return status
```

**`credited`.** The token was redeemed. Callers must not assume that all input was covered, because the credit reaches only the part that the first model read from its cache, and a cache write can appear on the bill anyway.

**`answered_without_credit`.** The helper records `reason`, which identifies the failed check. It also keeps the token, since a corrected retry sent within 5 minutes can often still redeem it.

**`token_dropped`.** The error path sets this label when it resends without the token. That is mandatory after `fallback_credit_token: has expired; retry without it`, which the API returns once more than 5 minutes have passed. It is optional in two other cases. If the retry's model isn't a permitted fallback model, the alternative is to choose a permitted one. If a field, message or beta differs from the refused request, the alternative is to restore it.

**`needs_caller_decision`.** The helper stops here when the token must be discarded and server tools already ran. A tokenless retry would execute and bill those tools a second time, so the caller receives the cost or the error.